When the databases involved belong to the person using Claude, Claude has no way to reach them through the plugin alone. A Mac app is needed, and that app is Supersql, the companion to the Claude marketplace plugin of the same name. On credentials, the plugin's listing says: "It never asks for a password."